**Q: 404 from the Compliance API effective settings call. Typo in my org ID, or something else? How do I tell?**

The status alone won't tell you. `GET /v1/compliance/organizations/{org_uuid}/settings` answers with an identical 404 Not Found in four cases: the organization is unknown, the ID isn't a valid UUID, the organization lies outside your parent's tree, or your parent organization lacks access to the endpoint. The 404 therefore reveals nothing about whether the organization exists.

Try other linked organizations, using `uuid` values from the organizations list. When every request returns 404, access is the thing to check: this endpoint is enabled per parent organization, separately from the rest of the Compliance API, and your Anthropic representative is the person to contact.